A company sells a supply chain planning assistant that some customers host through AWS, others through Google Cloud, and others through Microsoft. The product lead wants a live status line during Claude's long reasoning, but only if it can ship to all of them.

Thinking titles, short streamed lines describing what Claude is working on, cover that spread. They are in beta through the Messages API on the Claude API, Amazon Bedrock, Claude Platform on AWS, Claude Models on Google Cloud (Anthropic managed and Google managed alike), and Microsoft Foundry. On these platforms all models that support the feature, such as Claude Opus 5.6, can use it.

Each request streams, sets `thinking.display` to `"titles"`, and sends the `thinking-display-titles-2026-12-01` beta header. Amazon Bedrock's `bedrock-runtime` endpoint is a separate case with its own model list, where Claude 4.6 and earlier models might reject the header with a 400 error.